A developer expected a Claude API request to hit the prompt cache, found that it missed, and wants the reason instead of a guess. Claude Platform has a feature meant for this situation, called cache diagnostics. Instructions for tracing the cause of a miss are at `https://platform.claude.com/docs/en/build-with-claude/cache-diagnostics.md`. Before trying it, the developer should confirm there whether a beta header has to be sent.